Marta runs internal tools for an architecture firm and is setting up access for two teams. A small pilot crew should get everything Claude offers, experiments included. The project managers should get everything that is fully released. She has started flipping switches one by one and keeps losing her place.

Custom roles on the Claude Enterprise plan have a shortcut. When creating or editing a role in Organization settings > Roles, the Capabilities tab has a Capability access option that grants every capability at once. "All capabilities" grants every capability, including those in beta and research preview, which suits the pilot crew. "All generally available" grants every generally available capability, which suits the project managers.

A role can only grant what is enabled for the organization. If a feature is disabled at the organization level, no custom role gives access to it.